"Handled" is the third email bucket in the inbox-manager skill of Anthropic's Small Business plugin. It covers receipts, newsletters, shipping notices, calendar invites already accepted, platform notifications and automated reports. The skill tells Claude to report this bucket as a count with categories, never as a list, in a single line such as "41 handled — 22 receipts, 9 newsletters, 6 shipping, 4 platform notices." The owner can ask to see any category.